`incident-investigate`, the investigation skill of Anthropic's claude-tag-oncall plugin, keeps its interim updates short. Each one opens with a bold `**TL;DR:**` header over at most two short sentences, followed by the one or two leads being worked, with three as the upper limit. When a chart or flow chart explains the cause or provides evidence for it, the skill renders it to an image and posts it as a separate message.